**`MaxListCost.Amount`: what unit, and why the quotes?** C# SDK, Claude Managed Agents. I need a five-dollar cap on a test session.

The unit is cents, and the value is written as a string. In a Managed Agents session budget, `MaxListCost` pairs an `Amount` with a `Currency`, so with `Currency = "USD"` the string `"500"` means $5 and `"2500"` means $25.00. For your test, put this property in the beta call `client.Beta.Sessions.Create`:

```csharp
Budget = new() { MaxListCost = new() { Amount = "500", Currency = "USD" } },
```

If your configuration stores dollar figures, convert them to cents before filling in `Amount`. Check the number carefully before creating the session, since a budget can't be added once the session exists.